Instructors on a fraud-investigation course want a timeline view that marks where one model declined and another carried on. The course assistant is written in Python, calls Claude Fable 5.2 (`claude-fable-5-2`), and uses the Claude API's beta server-side `fallbacks` parameter, which re-runs a declined request on another model.

The hand-offs are recorded in `response.content`. A block whose `type` is `"fallback"` marks a switch point, and there is one for each model that ran and declined the turn:

```python
for block in response.content:
    if block.type == "fallback":
        print(f"{block.from_.model} declined; {block.to.model} continued")
```

In the Python SDK the declining side is `from_`, with a trailing underscore, while the continuing side is plain `to`. The timeline will have no marker on sticky turns, which a fallback model serves without any `fallback` block. To detect those, look for a `fallback_message` entry in `response.usage.iterations`.